Teaching AI Fluency, a Claude Academy course for faculty and instructional designers, presents four approaches to teaching the AI Fluency Framework by Dakan and Feller: linear, non-linear, focused, and loop-based. By the end of the course, an educator should be able to select one of these approaches and adapt it to their students and their context.